**Session, memory store and Dreaming**

Session, memory store and Dreaming are three Claude Managed Agents primitives that the "Agents that remember" workshop (Code with Claude 2026) arranges on a spectrum from "cheap, live" to "batch, distilled." A session is an isolated context in which nothing persists. A memory store, in the middle, is a persistent filesystem that the agent reads and writes across sessions. Dreaming reads transcripts and writes a new store, giving consolidated recall.